# Code review: tag headers in a Claude Desktop on 3P configuration

This change adds usage tags (beta) to Claude Desktop on 3P. A usage tag is an administrator-defined label that users fill in for cost tracking, and its `header` field (Claude Desktop 19.28495.1 or later) sends the value with each model request of a tagged chat, task, or Code session.

```json
{
  "usageTags": [
    { "name": "client.code", "required": true, "header": "X.Client" },
    { "name": "team", "values": ["Audit", "Tax"], "header": "Authorization" }
  ]
}
```

**`client.code` is a valid name.** Tag names allow up to 64 letters, digits, dots, hyphens, and underscores. With `required` set to `true`, nobody can create a project without filling the tag in.

**`X.Client` must change.** Header names follow a narrower rule: up to 64 letters, digits, hyphens, and underscores, with no dots. Any other character makes Claude Desktop ignore the tag itself. Use `X-Client`.

**`Authorization` must go.** A tag should never name a header that carries a credential. The tag's header replaces a same-named header from `inferenceCustomHeaders` or a credential helper, and only requests without the tag keep the original. For the same reason, check that the new names don't collide with headers you already send.

```json
{
  "usageTags": [
    { "name": "client.code", "required": true, "header": "X-Client" },
    { "name": "team", "values": ["Audit", "Tax"], "header": "X-Team" }
  ]
}
```

**Notes for the gateway owner.** Requests will carry values such as `X-Client: Acme`, whether or not a collector is in use. Characters outside printable ASCII are percent-encoded, so `Zürich` shows up as `Z%C3%BCrich`. The value is whatever the user chose, so it must not be used to grant access. Code sessions started by a launcher don't send the header.